To give a Claude Managed Agents agent standing instructions, such as acting as a thorough and constructive senior code reviewer, write them into the body that creates the agent. The text goes in the top-level `system` string, a sibling of `name`, `model` and `tools`. This cURL call uses the `managed-agents-2026-04-01` beta and shows `system` in place:

```bash
curl -X POST https://api.anthropic.com/v1/agents \
  -H "Content-Type: application/json" \
  -H "x-api-key: $ANTHROPIC_API_KEY" \
  -H "anthropic-version: 2026-10-21" \
  -H "anthropic-beta: managed-agents-2026-04-01" \
  -d '{
    "name": "Code Reviewer",
    "model": "claude-opus-5-6",
    "system": "You are a senior code reviewer. Be thorough and constructive.",
    "tools": [
      {
        "type": "agent_toolset_20260401",
        "default_config": { "permission_policy": { "type": "auto" } },
        "configs": [
          { "name": "web_fetch", "enabled": false },
          { "name": "web_search", "enabled": false }
        ]
      }
    ]
  }'
```